Operational, Financial and Compliance are three of the six risk categories in the risk-assessment skill of Anthropic's Operations plugin. The skill illustrates Operational risk with process failures, staffing gaps and system outages. For Financial risk it lists budget overruns, vendor cost increases and revenue impact. Under Compliance risk it places regulatory violations, audit findings and policy breaches.